**First time here: how can I see the expiry right after uploading a 24-hour PDF?**

*I'm learning the Claude Java SDK and want to log something confirming that my upload got a lifetime.*

Print `expiresAt()` from the `FileMetadata` object that the Claude Files API upload returns. With `client` as your SDK client, this uploads a PDF that expires after 86,400 seconds (one day) and prints its ID and expiry:

```java
import com.anthropic.models.files.FileMetadata;
import com.anthropic.models.files.FileUploadParams;
import java.nio.file.Paths;

FileMetadata temporary = client.files().upload(
    FileUploadParams.builder()
        .file(Paths.get("/path/to/doc.pdf"))
        .expiresInSeconds(86400L)
        .build());
System.out.println(temporary.id() + " " + temporary.expiresAt()); // an Optional
```

`expiresAt()` returns an `Optional`, which is empty for files without an expiry. The code needs SDK 2.56.0 or later and no beta header. The day is counted from the upload and can't be changed later, and expiry is not a guaranteed-deletion control.